Advice can reach its output limit even when the visible text is shorter than that limit. In the Claude Messages API's beta advisor tool, the tokens an advisor model spends thinking draw on the same per-call allowance as the guidance it returns to the executor model. You can spot the case in the result: `stop_reason` reads `"max_tokens"` where `"end_turn"` would be typical. The allowance in question is the `max_tokens` parameter on the advisor tool definition, so size it for thinking plus text.